**`subject_prefix` sounds loose. If I put an Entra object ID in it for an Anthropic federation rule, could another identity match too?**

Not if you supply the full 36-character object ID. In Workload Identity Federation for the Claude API, a federation rule can check the token's subject with `subject_prefix`, either alongside the `claims` map or in place of it. For Azure managed identities, Microsoft Entra `sub` values are fixed-length canonical GUIDs, so a prefix containing the entire ID matches that one subject only. This guarantee comes from Entra's subject format; `subject_prefix` in general does not provide it. A wildcard or partial GUID matches more identities than you intend, so never use one.